**What happens after the executor calls the Claude advisor?**

*With my own tools I run the code and send back a result. Do I have to call the advisor model myself and paste in its answer?*

You don't. With the Claude API advisor tool (beta), Anthropic runs that step on the server. After the executor (your request's main model) emits its `server_tool_use` call, three things follow. First, the advisor model runs server-side in a separate inference pass and receives the executor's transcript as quoted context. Second, the advisor's response goes back to the executor as an `advisor_tool_result` block. Third, the executor continues generating with the advice in hand. Your application supplies neither the advisor's context nor its result.